**Q: Added the collector domain to the allowlist. Still no telemetry from my open Claude Code cloud session. How long does it take to kick in?**

Waiting won't fix it. In a cloud session that was already running, Claude Code's OpenTelemetry export doesn't pick up changes to the environment's network allowlist. Start a new session after you edit the allowlist. For a Claude Tag channel, send this message in the channel:

```
@Claude !restart
```

If you export metrics, confirm the fix by looking in your backend for `claude_code.session.count`, which Claude Code emits when a session starts. Also check that the collector is served over `https://` on port 443.